**400 on environment create. `packages` has npm entries, networking is `limited`, and `registry.npmjs.org` is allowlisted. What's missing?**

The `allow_package_managers` flag. In Claude Managed Agents (beta), any cloud environment that combines `limited` networking with a `packages` field (which preinstalls packages into the sandbox) must set `allow_package_managers` to `true`. The flag defaults to `false`, and without it the API rejects the request with a 400 error. Putting the registry in `allowed_hosts` doesn't satisfy the check. This Python request meets the rule:

```python
environment = client.beta.environments.create(
    name="node-tools",
    config={
        "type": "cloud",
        "packages": {"npm": ["express@4.18.0"]},
        "networking": {"type": "limited", "allow_package_managers": True},
    },
)
```